A growth marketer looks at the sign-up form for his company's accounting tool. The button at the bottom reads "Submit", and he suspects that it tells visitors very little about what happens next.

The ux-copy skill in Anthropic's Design plugin has three rules for a call to action (CTA), the label that prompts a user to do something. First, a CTA should start with a verb; the skill's examples are "Start free trial", "Save changes" and "Download report". Second, it should be specific, and the skill uses this very case: "Create account", not "Submit". Third, the outcome should match the label.

By those rules his button becomes "Create account", provided that clicking it does create an account. If the click begins a trial instead, "Start free trial" is the label that matches the outcome.